**Q: I review plugin commands for our team. What errors should I look for first in a Claude Code plugin's slash commands?**

The examples in the command-development skill, part of the plugin-dev plugin in anthropics/claude-plugins-official, list four common mistakes to avoid:

1. Using relative paths, such as `./scripts/analyze.js`, instead of `${CLAUDE_PLUGIN_ROOT}`, the environment variable for the plugin's root.
2. Forgetting to allow required tools. A bash execution will fail without Bash permission, which is declared in the `allowed-tools` frontmatter field.
3. Not validating inputs, for example deploying to whatever environment `$1`, the first argument, happens to name.
4. Hardcoding plugin paths, such as one beginning `/home/user/.claude/plugins/my-plugin/`, which breaks on different installations.

For each mistake, the file `examples/plugin-commands.md` pairs the faulty form with a correct or better one.